**I'd like to log what Claude's script printed after it finished calling my tools. Where in the Claude API response is that?**

When a programmatic tool calling run (Claude's code calling your tools from code execution) completes, find the `code_execution_tool_result` block. Its `content` is an object of type `code_execution_result`, and the printed output is in `stdout`. The same object has `stderr`, a `return_code`, and its own `content` array. For a successful run it can look like this, with `return_code` at 0 and both `stderr` and the inner array empty:

```json
{
  "type": "code_execution_result",
  "stdout": "Analysis complete. Top 5 customers identified from 847 total records.",
  "stderr": "",
  "return_code": 0,
  "content": []
}
```